**Where does the orchestration example decide which function handles a tool call, and what if the name isn't one it knows?**

The main loop of Anthropic's Python orchestration mode example for the Claude API matches on `block.name` for each `tool_use` block, except when the response stopped at `max_tokens`, in which case nothing runs. `Workflow` goes to `run_workflow(self.model, block.input.get("subtasks", []))`, which fans out to subagents. `bash` goes to `handle_bash_block(block)`. Any other name produces `unknown tool: <name>` as an error result. Each outcome is recorded in this shape:

```python
{
    "type": "tool_result",
    "tool_use_id": block.id,
    "content": output,
    "is_error": is_error,
}
```

All of these blocks return together in one user message. Be careful with bash: it executes model-written commands directly on your machine with no sandbox, so add sandboxing before going beyond local experimentation.